**Q: Is there an API call that shows the baseline Claude Code settings our company pushes out? I'd like to read them from a script.**

Yes, if your organization is on Claude Enterprise. The Claude API has an endpoint called Get RBAC Group Default Claude Code Managed Settings, which you call as `GET /v1/organizations/claude_code/managed_settings/rbac_group_default`. It retrieves your organization's default Claude Code managed settings, meaning the ones that members receive in `rbac_groups` mode when they belong to no RBAC Group in `rbac_group_order`.

The endpoint is part of the Claude Code Managed Settings API. That API is in beta and is offered to Claude Enterprise organizations only, so other organizations can't use it. Your requests also need the `anthropic-beta: ce-claude-code-managed-settings-2026-10-06` header.